**Task lists and scheduled jobs for a group of agents**

Nadia leads a small studio that is porting an app to a new framework. She wants several agents in Claude Code to create and update tasks and to manage scheduled jobs, and she needs to know which kind of agent keeps the tools for that.

Teammates, the agents in Claude Code agent teams, do. Claude Code filters the tools that subagents inherit from the main conversation, but teammates additionally keep two groups:

- **Task tools**: `TaskCreate`, `TaskGet`, `TaskList`, and `TaskUpdate`
- **Cron tools**: `CronCreate`, `CronDelete`, and `CronList`

None of these seven is on the list of built-in tools that an ordinary background subagent keeps. Claude Code removes most built-in tools outside that list, so a background subagent shouldn't rely on them. For work that depends on the task and cron tools, Nadia uses an agent team.